The design department at a furniture manufacturer has one fixed monthly sum for Claude Enterprise. Two industrial designers use Claude heavily, and the other ten open it a few times a week. Tomás, the admin, divided the sum by twelve, so the two busy designers ran out early while most of the money sat unused.

What Tomás set was a group spend cap, which gives each member the same individual limit. His situation calls for a pooled group budget, which gives the whole group one shared monthly amount that every member draws from. A pooled budget is meant for a team that has a fixed budget but uneven usage across members.

He can set it in Organization settings > Usage > Spend limits > By group/tier by opening the group's menu, selecting "Edit limit," and entering a Monthly pooled budget.